**I assumed that anything going to a customer's executives should be the longest, most thorough message we send. Is that how Anthropic's customer-support plugin drafts it?**

It's the reverse. The plugin's `/draft-response` skill, which writes customer-facing replies, says of executive communication that "Shorter is better," with a maximum of 2-3 paragraphs and a data-driven approach. The message type that is allowed to run long is the escalation response. The skill sets no paragraph limit there and says it should be as long as needed to be thorough. The condition attached is that the escalation response must be well-structured, using headers.